The converted specialist's own tasks look fine, yet the team lead at a car rental firm worries about side effects elsewhere in the assistant now that the main agent calls that subagent as a tool.

Step 4 of the skill in Anthropic's single-agent-loop-kit repository says to read the neighbours' tasks too. Tasks that chain the subagent with others (it runs, then another agent uses what it found) are where a structured result either helps or loses detail the old free-text summary carried.

Tasks that never used the subagent matter because the main agent has a new tool and an edited prompt. It should not start calling the tool where it did not delegate before, and "Paths that changed" in the comparison shows any different route. The main agent's input tokens per call need a look as well: a longer prompt and one more tool definition are paid on every call of every task.